# Which Call Do I Need? Data Controls for Claude on Google Cloud's Agent Platform

Claude on Google Cloud's Agent Platform has per-project data controls, which involve encryption keys and storage buckets set by region. The Claude API exposes them through its beta organization Providers endpoints. This guide matches common tasks to the right call.

**You want to see which keys and buckets a project has.** Use Get Google-Managed Project Data Controls, filling in `{project_number}` for the Google Cloud project:

```
GET /v1/organizations/providers/google/projects/{project_number}/data_controls
```

**You want to check the state of a region.** The same `GET` call answers this, because each region's status comes back along with the project's encryption keys and storage buckets.

**You want to enable or disable a control.** Send a request to Update Google-Managed Project Data Controls. Its path is identical, and its method is `POST`:

```
POST /v1/organizations/providers/google/projects/{project_number}/data_controls
```

**You want a region to use a different key or bucket.** That change also goes through the `POST` endpoint, which can alter the key or bucket set for a region.

**You want everything else left alone.** Include only the controls and regions that should change. In the words of the API reference, "Controls and regions that you leave out stay as they are." Omitting a control from an update does not turn it off, and omitting a region does not clear its key or bucket.

As an example, suppose an administrator needs to change the storage bucket for one region of a project. The administrator can call `GET` to view the present buckets and region statuses, and then call `POST` with a change for that single region. The project's other regions keep their existing settings.